**Q: How is Claude supposed to work out which portfolio system to query in the portfolio-rebalance-review skill?**

It searches by name. The skill, part of Anthropic's Claude for Financial Advisors plugin, notes that where portfolio data lives depends on the firm. It can sit in the portfolio platform (Orion Connect, Addepar or Envestnet/Tamarac) or in the custodian, for example Schwab. So the skill tells Claude to look for each platform's tools by the platform's own name to see which are actually connected, and not to guess at tool-name prefixes. A system whose tools are in Claude's tool list, or come back from a `ToolSearch` by the system's own name, counts as connected and callable.